Suppose a plaintiff holds a valid contract with a third party, and a defendant who knows of it acts intentionally to induce breach or disruption. If the contract is actually breached or disrupted and damages follow, all five elements of a baseline list in Anthropic's litigation-legal plugin are in play. That list, which yields to the controlling law of the jurisdiction, cites Restatement (Second) of Torts § 766 together with California's pattern jury instruction CACI 2201. The claim-chart skill's element templates label it tortious interference with contract.